**Exercises: predict the outcome of a multiagent configuration**

The problems use this agent setting from Claude Managed Agents (beta, header `managed-agents-2026-04-01`; the `multiagent_20261001` type is not available on Amazon Bedrock):

```json
{
  "multiagent": {
    "type": "multiagent_20261001",
    "subagents": {
      "type": "enabled",
      "inline_agents": { "type": "disabled" },
      "predefined_agents": ["agent_01J8XkN5uT3vHpLqRfWdY2", { "type": "self" }]
    },
    "workflows": {
      "type": "enabled",
      "inline_agents": { "type": "disabled" },
      "predefined_agents": [
        { "type": "agent", "id": "agent_01Lm4cV8yQ2tNs7XbKdR5h", "version": 2 }
      ]
    }
  }
}
```

**1. Who can receive work?**
*Answer:* Every subagent and every agent in a workflow run is either predefined (created earlier and listed) or inline (unsaved, defined on the spot), and both kinds normally work under either setting. Inline agents are disabled twice here, so only listed agents remain. Delegation can go to `agent_01J8XkN5uT3vHpLqRfWdY2` and to copies of the agent itself. A workflow, which is a background program that runs many agents, can use version 2 of `agent_01Lm4cV8yQ2tNs7XbKdR5h`.

**2. An update empties `workflows.predefined_agents` and touches nothing else. Does it succeed?**
*Answer:* It fails with a 400 error. The server checks the settings as they stand after the update, and `workflows` would have inline agents off with no agent listed. A setting in that state needs at least one entry.

**3. Must both settings disable inline agents together?**
*Answer:* No. `{"type": "disabled"}` can be applied under `subagents` alone, under `workflows` alone, or under both.

**4. A session starts with agent configuration overrides. Which listed entries pick them up?**
*Answer:* Only the copies made through `{"type": "self"}` do, along with the agent that the session runs. The two agents referenced by ID are unaffected.